While reviewing a teammate's pull request, a backend engineer at a logistics firm finds a Python function called `do_it(x)` that is meant to be called by Claude in their Vertex AI application. Nobody can tell what it does without reading the whole body.

This code is a tool function: a plain Python function that is executed when Claude determines it needs extra information to complete a task. One best practice for tool functions is to use descriptive names. Both the function name and the parameter names should clearly indicate their purpose. A good model is this signature:

```python
def get_current_datetime(date_format="%Y-%m-%d %H:%M:%S"):
```

The name `get_current_datetime` says what the function returns, and `date_format` says what the argument controls. The engineer asks the teammate to rename both `do_it` and `x` so that each states its job just as plainly.